**We're scripting onboarding with the Anthropic TypeScript SDK. How do I put a teammate into a workspace and then check who's in it?**

Both steps use the beta resource `client.beta.organization.workspaces.members`, and both take the workspace ID as the first argument. In this snippet, `client` is your Anthropic SDK client.

```ts
// POST /v1/organizations/workspaces/{workspace_id}/members
client.beta.organization.workspaces.members.add(workspaceID, { ...params });

// GET /v1/organizations/workspaces/{workspace_id}/members
client.beta.organization.workspaces.members.list(workspaceID, { ...params });
```

The method that puts a user into a workspace is named `add`, not `create`, and it returns a `BetaWorkspaceMember`. The `list` method sends a GET to the same path and returns a `BetaWorkspaceMembersPage` holding the workspace's members.